**Gateway** is one of the connection types in Claude Tag's Federated agent access. A gateway is a service that you run. It verifies the identity token Claude presents, maps the agent to permissions, and forwards the request to your internal systems using credentials that you hold. It fits when you want a single entry point in front of internal APIs. A sample gateway at `https://github.com/anthropics/claude-tag-wif-gateway-sample` serves as a starting point.